**Q: In Anthropic's market-researcher template, `sector-reader` pulls data from CapIQ while it goes through the industry reports, doesn't it?**

No. In the `market-researcher` managed-agent template from anthropics/financial-services, `sector-reader` has no connectors at all. The CapIQ and FactSet connectors belong to `comps-spreader` and the orchestrator, and they are read-only.

`sector-reader` is the only one of the template's three tiers that touches untrusted documents, meaning third-party reports and issuer materials. Its tools are limited to `Read` and `Grep`; it does not have `Write`, `Edit`, `Glob` or `Agent`. What it returns is also constrained: its output is JSON that is length-capped and schema-validated.